After porting a ferry-timetable chatbot on Claude Fable 5.2 to a cloud platform, a developer has two questions. Do the beta names from the Claude API version need translating? And what should happen when a long chat suddenly returns a 400 because earlier turns were altered?

Platforms that offer the betas related to preserved thinking (the check that replayed `thinking` blocks match their original conversation) use the same names, so nothing needs translating. Availability varies, however. Each beta's own page lists its platforms, and for any other platform that platform's own documentation should be read before assuming the controls exist.

Where the controls are not offered, the opt-in test with `drop_block` or `error` cannot be run. Recovery from the 400 is then to strip the thinking and retry, with the strip recorded and persisted as part of the stored conversation.